**What does `/review-contract` in the LegalZoom plugin check?**

The command works out what kind of agreement it has been given and extracts the governing jurisdiction. It also evaluates key provisions; the LegalZoom plugin's listing in the Claude marketplace names liability, IP (intellectual property), confidentiality and payment terms, and says that more are covered. Clauses that need negotiation are flagged, and `/review-contract` recommends attorney review when that is warranted. Contracts can be given to it as PDF, DOCX or pasted text. The listing notes that the plugin's AI-generated analysis includes disclaimers that it does not constitute legal advice.